Just ahead of the irreversible step in setting up an AWS KMS key, Claude asks you to acknowledge your reading. For a Claude Platform workspace, the irreversible step is attaching the key, so the prompt falls between **Save** and **Confirm**. For a Claude Enterprise organization, it's adding the key, and the prompt comes inside **Add key** before you can move on with **Continue**. The acknowledgment is a checkbox stating that you have read the documentation for customer-managed encryption keys (CMEK).